An immunology postdoc has found which stretches of chromatin open differently between two cell clusters, and she now wants to look for recurring sequence patterns in those regions. The PeakVI reference (`atac_peakvi.md`) in the scvi-tools skill of Anthropic's bio-research plugin handles motif analysis by exporting the significant differentially accessible peaks and running HOMER, MEME or chromVAR on them.

Two tables come from earlier steps. `da_sig` holds the peaks that passed the differential accessibility filter, and `peak_bed` holds `chrom`, `start`, `end` and `peak` columns parsed from names such as `chr1:1000-2000`. She matches one against the other and writes a tab-separated BED file with no header and no index column:

```python
da_sig = da_results[
    (da_results['is_da_fdr_0.05']) &
    (abs(da_results['lfc_mean']) > 1)
]

sig_peaks = da_sig.index.tolist()
peak_bed_sig = peak_bed[peak_bed['peak'].isin(sig_peaks)]
peak_bed_sig.to_csv("significant_peaks.bed", sep='\t', index=False, header=False)
```

The resulting `significant_peaks.bed` is the input for the motif tool.